A staffing firm's developer removed an outdated résumé-formatting plugin, struck it from her tracking spreadsheet, and saw it in the next listing anyway. Her script had ignored the response.

The call was a delete through the Plugins API, which needs an Enterprise Admin API key with the `write:plugins` scope in a Claude Enterprise organization:

```
DELETE /v1/organizations/plugins/{plugin_id}
```

The plugin lived in the library marketplace, the one created by the organization's first upload. The firm's customer-managed encryption key was unavailable at the time. Under that condition, deleting a library-marketplace plugin can return `400 cmek_key_disabled`, and the plugin is then not deleted. Its skills must first be withdrawn from claude.ai, and that step needs the key.

She now updates the spreadsheet only after a successful response. On `cmek_key_disabled`, the script keeps the plugin ID and sends the delete again after the key is restored. The request can also return `503`.